With `private_key_jwt`, an Okta service app authenticates to Okta without a stored shared secret, and this is the typical method for workloads federating to the Claude API through Workload Identity Federation. It is set up by choosing **Public key / Private key** as the app's client authentication and registering the workload's public JWK. A client secret remains an option, on the condition that the environment has a secure way to store it.